**Q: Zoom Meeting SDK, Windows. How do I get hold of the caption controller?**

Call `GetMeetingClosedCaptionController()` on `IMeetingService`. It returns an `IClosedCaptionController`, the interface through which the Zoom Meeting SDK offers both manual closed captions and live transcription. This is the path laid out in the Windows captions guide of the Zoom plugin, a partner-built Claude plugin in Anthropic's knowledge-work-plugins repository. The guide's architecture outline puts `IMeetingService` at the top, the getter beneath it, and the caption methods on the returned controller. Those methods include `SetEvent(IClosedCaptionControllerEvent*)`, `EnableCaptions(bool)` and `StartLiveTranscription()`, so the controller has to be obtained from the meeting service before any of them can be called.